**I asked Claude to move ten emails to another folder. Only one had a blocked label, yet none of them moved. Why didn't it do the other nine?**

One blocked email is enough to refuse the whole action. With sensitivity label blocking (beta, Enterprise plans), the Microsoft 365 connector won't let Claude reply to, forward, move, change, send, or delete an email or draft that has a blocked Microsoft Purview sensitivity label. The same applies when the label can't be determined. If the action covers a thread or several emails, the connector doesn't carry out part of it. In your case, the single labeled message stopped the move for all ten.